Claude Code hit an internal failure on Farid's machine in the middle of a migration script. He wonders whether details of the crash were sent anywhere, and whether his home directory path or email address went with them.

Claude Code has error reports for this. When error reporting is on, a report holds error messages and stack traces from Claude Code's own internals, and it goes over TLS to a third-party error tracking service.

Redaction comes first. Before anything leaves Farid's machine, Claude Code strips known patterns of secrets, file paths, email addresses, and other personal information. The redaction works on known patterns.

To stop error reports altogether, he sets an environment variable:

```bash
export DISABLE_ERROR_REPORTING=1
```

This switch leaves feature-flag evaluation alone.